**Q: Our procurement team saw "Claude Models on Google Cloud (Anthropic managed)" as an option for Claude Desktop and asked me who we'd pay and whose contract covers what people type. I honestly couldn't tell them.**

You pay Google Cloud, and Anthropic's contract covers the conversations. In Claude Desktop on third-party (3P) mode, the mode where you configure the inference provider, choosing Claude Models on Google Cloud (Anthropic managed) means Google Cloud bills the usage. The conversations themselves are sent to Anthropic and governed by Anthropic's Commercial Terms of Service.

Tell procurement not to confuse it with Google Cloud's Agent Platform, a separate provider option. There, conversation content goes only to your configured inference endpoint, and Google Cloud governs data handling at that endpoint.